**I'm new here and calling the Claude API directly. Which models let me summarize a long chat and still send back the reasoning from recent turns?**

You're describing compaction with preserved thinking: the API writes a summary of older messages, and the thinking blocks in the turns you keep can stay valid. On the Claude API it is a beta feature of the Messages API, available on nine models:

- Claude Fable 5.2 and Claude Fable 5.1
- Claude Mythos 5.2 and Claude Mythos 5.1
- Claude Opus 5.6 and Claude Opus 5.5
- Claude Sonnet 5.6 and Claude Sonnet 5.5
- Claude Haiku 5.5

Requests need the `compact-2026-09-04` beta header. This list describes the Claude API, and some other platforms, such as Amazon Bedrock, support fewer models.